# Five Mistaken Assumptions About the Claude Memory Tool

The Claude API memory tool (`{"type": "memory_20250818", "name": "memory"}`, no beta header needed) lets Claude keep files under `/memories` between conversations. It is client-side: Claude requests file operations, and your handler code runs them. These five assumptions lead to wrong implementations.

**"My system prompt has to tell Claude to check memory first."** The API adds that instruction itself whenever the tool is in `tools`. The inserted text starts with "IMPORTANT: ALWAYS VIEW YOUR MEMORY DIRECTORY BEFORE DOING ANYTHING ELSE." and continues with a "MEMORY PROTOCOL". Your application doesn't need to send it.

**"Every prompt needs housekeeping rules."** The tool description that Claude receives already asks for an organized memory directory. A reinforcing note is for the case where files become cluttered anyway.

**"`create` arrives only for new files."** The tool description says that `create` "creates or overwrites" a file, so plan for calls on occupied paths. The reference answer is `"Error: File {path} already exists"`, and overwriting is also a valid choice. That freedom does not extend to `rename`, which should leave an existing destination untouched and return `"Error: The destination {new_path} already exists"`.

**"A `str_replace` without `new_str` is malformed."** The field is optional. This call deletes the matched text and inserts nothing:

```json
{
  "command": "str_replace",
  "path": "/memories/preferences.txt",
  "old_str": "Favorite color: blue"
}
```

**"The platform protects my storage."** Your application executes each operation that Claude asks for, so the safeguards are yours to write. One of them is mandatory: every path in every command must be validated, because a path such as `/memories/../../secrets.env` can escape the memory directory.